A museum is preparing audio-guide scripts for a new exhibit, and its developer drafts them with Claude. The curator wants to know whether machine-written scripts are marked in any way, so the developer starts sketching a footer that would tag each file as generated.

Before building that, it helps to know what Claude Platform already does. Text generated by supported Claude models carries Anthropic's text watermark, a mark of AI-generated content. The word "supported" matters, because coverage extends only to certain models and platforms. Anthropic lists them in its support article "How Claude marks AI-generated content," at https://support.claude.com/en/articles/16266773-how-claude-marks-ai-generated-content. The developer should look up the museum's model and platform there before answering the curator. For background on the mechanism, Anthropic publishes "How Claude's text watermark works" at https://www.anthropic.com/news/claude-text-watermark.